**My handler watches thread idle events for `budget_reached`, and it missed a paused Managed Agents session: the thread said `end_turn`. What happened?**

You're listening at the wrong level. In Claude Managed Agents (beta), a thread's last request can cross the session's spend cap and finish its turn at the same time. That thread then reports `end_turn` on its own `session.thread_status_idle` event, even though the session as a whole reports `budget_reached`.

Base your detection on the session-level `stop_reason`, which appears on the `session.status_idle` event. That value is the signal that the session paused at its budget.